**Which plugin eval checks are free and which add cost**

Whether a check in a Claude Code plugin eval costs anything depends on whether a judge model has to be called. Checks that can be worked out directly from the transcript and the files are free: these are the `regex`, `tool_used`, `tool_order` and `file_exists` graders. Checks that need a model's verdict raise the cost of the run, and those are the `llm` and `baseline` graders. An author hoping to plug in their own grading code cannot do so, because `claude plugin eval` has no custom-code grader beyond these six types.